**sql-queries: PostgreSQL performance tips**

The sql-queries skill in Anthropic's Data Analyst plugin (anthropics/knowledge-work-plugins) gives five performance tips for PostgreSQL, an entry that includes Aurora, RDS, Supabase and Neon. It says to profile queries with `EXPLAIN ANALYZE` and to create indexes on columns that are frequently filtered or joined. For correlated subqueries it prefers `EXISTS` over `IN`. It recommends partial indexes for common filter conditions and connection pooling for concurrent access.